Who is calling decides the path in a split-endpoint OAuth configuration for Claude Platform MCP tunnels (research preview). Requests made by Anthropic's back end, for the discovery documents, `/register` and `/token`, arrive by way of the tunnel, so Anthropic's egress ranges don't have to be allowlisted on the authorization server. The request made by the user's browser goes to the public hostname you already run, which the allowlist includes. That single remaining public endpoint is `/authorize`.